# Checklist before updating Claude Desktop on 3P to 20.12914.0 or later

Version 20.12914.0 of Claude Desktop on third-party (3P) lets Claude Code on a Linux or macOS SSH host sign in with AWS or Google credentials kept on that host. Administrators who allow SSH remote sessions through `sshHostAllowlist` should review these items first.

- **Find credentials already on the hosts.** Where the configured credential kind uses a sign-in on the host, new sessions use existing credentials as they are. To prevent that on a host, keep it off `sshHostAllowlist` or have a launcher start Claude Code there.
- **Consider how far those credentials reach.** Commands that Claude runs on the host can use them too. A gcloud sign-in holds every Google Cloud permission that the user has. An IAM Identity Center sign-in opens all AWS accounts and roles assigned to the user, beyond the role named in the profile.
- **Confirm that each allowlisted host names your launcher, or remove the host.** If Claude Desktop finds no launcher, a new session uses the user's sign-in on that host. Earlier versions refuse such a session, with the exception of an Amazon Bedrock named profile.
- **Verify that `claudeCodeProcessWrapperEnabled` is `true`.** Check every device, and the bootstrap response if you use a bootstrap server. A device without the setting skips the launcher.
- **Review what the launcher supplies.** When it starts Claude Code, Claude Desktop passes no inference credential and refuses no credential kind. Claude Code uses whatever the launcher or the SSH account's environment sets, or, on Google Cloud's Agent Platform, the account's application default credentials.